A firewall team may see a Claude Desktop on third-party (3P) device contact `downloads.claude.ai` even though it was set up with the offline installer, which bundles the VM workspace bundle and Claude CLI binary. Offline-installed devices still request signed picker metadata from that host, just as standard installations do. That metadata is the Claude Code model catalog, and running the app doesn't depend on it.